The privacy-legal plugin's reg-gap-analysis skill, in Anthropic's claude-for-legal repository, instructs Claude to research the currently operative requirements for every regulation category relevant to the new rule before it drafts the gap analysis. Claude is told to cite primary sources and to flag uncertainty for attorney verification instead of asserting a rule it has not confirmed. The skill also requires verifying currency. Its reasons are that new state laws come online each legislative session and that regulators issue interpretive guidance which shifts what "compliance" means for a given control.